**Q: "Parallel tool use" on Claude Platform: is that me firing off several API requests at the same time, or something else? I keep seeing the phrase and I'm guessing.**

It's something else. Parallel tool use means that a single Claude response contains calls to several tools. The term describes what comes back in one response from the Messages API, and the number of requests that you send has nothing to do with it.

Suppose you declared two tools, `run_tests` and `list_packages`. A response that holds a `tool_use` block for each of them is parallel tool use. A `tool_use` block is how a response expresses a tool call, so write your handler to look through the whole response for these blocks instead of stopping at the first one it finds.